An operations console for a customer-support product shows Claude Managed Agents records in a table with a button that flips the sort direction. It works on the first page, but clicking it on page three produces a 400 error.

The cause is a reused cursor. In Claude Managed Agents (beta), list endpoints that support sorting take an `order` query parameter with the value `asc` or `desc`. The cursor sent in the `page` parameter, an opaque value taken from an earlier response, encodes the `order` of the request that produced it. Sending that cursor with a different `order` returns 400.

The console had a `next_page` value from a `desc` request and sent it along with `order=asc`. To fix this, the sort button discards the saved cursor and requests the list with the new `order` and no `page` parameter. Later requests use the new cursors with that same `order`.